Seedance 2.0 Reference-to-Video (`seedance-2.0-r2v`) accepts any integer duration from 4 to 15 seconds, plus `auto`, according to the QuickDesign skill in the anthropics/claude-plugins-community repository. Lengths are not rounded to 5, 10 or 15, so the skill says to choose the tightest value that fits the segment's script. The model offers six aspect ratios: `9:16`, `16:9`, `1:1`, `4:3`, `3:4` and `21:9`.